**The 4096-character limit on Team Chat messages**

4096 characters is the limit for a Zoom Team Chat message given by the Zoom plugin's troubleshooting guide (anthropics/knowledge-work-plugins). Going past it, or including special characters, can leave a message cut off or scrambled. Three chained calls handle both problems: `.trim()`, a replacement that deletes control characters matched by `/[\x00-\x1F\x7F]/g`, and `.substring(0, 4096)`.

```javascript
function sanitizeMessage(message) {
  return message
    .trim()
    .replace(/[\x00-\x1F\x7F]/g, '')  // Remove control chars
    .substring(0, 4096);                // Enforce limit
}
```

The guide presents this function as the fix for "Message truncated or garbled".